**Q: Sequences aside, what tools does the Reply.io plugin give Claude for notes, blacklists, the inbox and mailboxes?**

Reply.io MCP for Claude lists several tools for contacts, accounts, the inbox, tasks and mailboxes. For notes there are `reply_add_account_note` and `reply_add_contact_note`. Contact ownership is handled by `reply_change_contact_owner`. Blacklisting has two tools, `reply_blacklist_contact` for a contact and `reply_add_blacklist_domains` for domains. The inbox tool is `reply_change_inbox_category`, and the task tool is `reply_complete_task`. For mailboxes, the list includes `reply_bulk_tag_email_accounts` and `reply_connect_email_account_warmup`. Claude uses these with the Reply.io account you sign in with.